# Worked Example: From Prospect List to Outreach Sequence With the Apollo Plugin in Cowork

Suppose a salesperson uses Cowork and has an outreach sequence already built in Apollo.io. She wants a list of leads and then wants contacts added to that sequence.

**Installing.** She clicks the Apollo plugin's install link, which points to the marketplace `apolloio/apollo-mcp-plugin` and the plugin `apollo`. That single step installs it. She restarts Cowork so that the Apollo MCP Server starts correctly, and she authenticates with her Apollo account.

**Prospecting.** She runs `/apollo:prospect` and describes her ICP, or ideal customer profile, in plain English. The skill looks for matching companies, bulk-enriches their firmographic (company-level) data, identifies decision makers, and uses bulk enrichment to reveal their contact info. She gets back a ranked table of leads, with ICP fit scores.

**Counting credits.** Bulk enrichment in `/apollo:prospect` and `/apollo:sequence-load` consumes 1 Apollo credit per person in the batch, so a batch of 20 people consumes 20 credits. People enrichment, which all three of the plugin's skills use, is likewise priced at 1 credit per person. The plugin's README states that the plugin will always give a warning before it consumes credits.

**Loading the sequence.** She runs `/apollo:sequence-load` with her targeting criteria. The skill finds matching contacts, enriches them, and creates them as contacts with deduplication. It previews the candidates before enrollment, bulk-adds them to her existing Apollo sequence, and shows a full summary once that is done.